**Q: We tweak our system prompt fairly often, but our tool definitions basically never change. Do we lose all the caching every time we edit the prompt?**

Not necessarily. Prompt caching in the Claude API is granular, and tools come before the system prompt in the cache order. With a cache breakpoint (a `cache_control` marker) on each, a request that has a new system prompt and the same tools shows a partial cache read for the tools and a cache write for the new system prompt. You pay to process only the parts that actually changed.

There is a condition. The partial read happens only when your tools alone reach the minimum length, since a breakpoint with too little content up to that point writes nothing to the cache.